**Writing outcome criteria directly in the event**

Short criteria for a deliverable can be written straight into the event that defines an outcome for a session in the beta Claude Managed Agents API. The inline form is `{type: "text", content}`; criteria held in a file use `{type: "file", file_id}` instead. One of the two has to be present, because the field that holds them, `rubric`, is mandatory on `user.define_outcome`.

```json
{
  "type": "user.define_outcome",
  "description": "Build a DCF model for Costco in .xlsx",
  "rubric": { "type": "text", "content": "Every assumption is labeled." }
}
```